**Text narration of a slide deck: what it enables**

A text narration is a page-by-page written account of a slide deck, produced in the Claude Cookbook by sending the PDF to `claude-sonnet-5-5` through the Claude API. Once it exists, the deck can be used in any text-only workflow, and vector search is one of them. The recipe adds a caution about quality: the narration is pretty good, but it is far from perfect.